Marisol plans warehouse shifts on a web scheduling board, and she wants her Claude-based assistant to pull a shift card from Monday's column over to Thursday's in a single motion. The browser toolset in the Claude Messages API has a tool for this, `left_click_drag`, whose input type is `BrowserLeftClickDragInput`. It presses at `from`, drags to `target`, and releases.

One condition applies to both ends of the drag: each must be a coordinate target (`BrowserCoordinateTarget`), meaning a point in the browser viewport measured in viewport pixels. An element reference, the kind of handle such as "ref_7" that `read_page` or `find` returns, is not accepted for `from` or for `target`. An input for Marisol's card looks like this:

```json
{
  "from": {"type": "coordinate", "x": 180, "y": 320},
  "target": {"type": "coordinate", "x": 760, "y": 320}
}
```